**Am I right that the conduct rules for the Anthropic SDK for Rust reach beyond GitHub issues, even to someone speaking publicly on the project's behalf?**

Yes. The Code of Conduct in the anthropics/anthropic-sdk-rust repository defines its scope in two parts. First, it covers all project spaces, naming issues, pull requests and discussions, along with "any other communication channels associated with this project." Second, it applies when an individual is representing the project in public spaces. The condition in that second part is representation: the rules follow a person into a public setting when that person is there representing the Anthropic SDK for Rust project.